**One repository, one owner, one branch, one trigger**

A deploy workflow on GitHub Actions should be accepted by Anthropic's workload identity federation only when it comes from the right repository, under the right owner, on main, after a push. Each condition is a claim in the rule's `match`: `repository_id`, `repository_owner_id`, `ref` set to `"refs/heads/main"` and `event_name` set to `"push"`. The `match` also carries `"audience": "https://api.anthropic.com"`, and the workflow has to ask for that audience. Because the `sub` format varies on GitHub, `subject_prefix` is avoided. Main still needs protection, as all jobs that a push to it starts pass the Claude Admin API rule, whose creation takes an `org:admin` OAuth token.